**Our count of `"mobile"` requests looks low compared with how often people use Claude on phones. What are we missing?**

Phone use hides under other values. In Inference hooks (Claude Enterprise only), `source.client` = `"mobile"` means an app on a phone or tablet, and your AI security server can see phone activity reported in three other ways:

* A page in a phone's browser reports `"web"`.
* The value can be `null` or absent for any app, and that includes a mobile app.
* A user can control a session on their computer from a phone, and the value can then be the computer's, such as `"cli"`.

Any rule keyed on `"mobile"` has the same gaps. Add a default policy for `null` or absent values.